Your Anthropic account team and Anthropic support both handle requests for further help with linked cloud accounts on Claude Platform. A linked cloud account is an AWS account, a Google Cloud project, or an Azure subscription that gets verified and linked in the Verification Portal. Either contact is appropriate when you need more help with one of them. The link for Anthropic support is https://support.claude.com/en/articles/9015913-how-to-get-support.